**I uploaded a new plugin version to our Claude Enterprise org and got a 200 back. That means everyone's on the new version now, right?**

Not necessarily. When you call Create Plugin Version (`POST /v1/organizations/plugins/{plugin_id}/versions`) in the Claude Plugins API, the uploaded version does become the one served to your organization's members, with one exception: if the Plugin's served version has been pinned, members don't move to the new upload.

The response can't settle the question, because it contains only the stored version, a `PluginVersion` object describing what you just uploaded. To find out which version members are actually getting, read the Plugin itself back after the upload and check which version it serves.